A marketing agency has just moved to Claude's Team plan. Tomás, an account manager, heard that Claude can look through company chat and documents, but he cannot use that capability yet, and nobody remembers switching anything off.

What he wants is Claude enterprise search, the "Ask Your Org" project for searching company knowledge. It is enabled by default within Admin settings for every Team and Enterprise plan organization, yet being enabled is only the starting point. An Owner has to complete the initial setup before other members can use the project, and Owners decide which apps are connected to it. After that, Tomás has his own step: each user must authenticate with the connected apps before starting to use them. He should ask an Owner to finish setup, then sign in to each app himself.